A statistics lecturer keeps his course plan as a numbered list in a spreadsheet. He knows every topic, yet he cannot tell why Week 6 comes before Week 7. In a list, a week forced into place by prerequisites looks the same as a week that landed there by habit or because the textbook put it there.

A dependency graph from Claude separates the two. When he attaches the syllabus and asks Claude which topics depend on which, the graph appears in the chat and distinguishes the weeks locked by real prerequisites from the ones placed by habit. That shows him where he has room to rearrange. He still compares Claude's tags with what he knows of his class, since they reflect Claude's own reading.